Deleting a session that uses a memory store in self-hosted Claude Managed Agents permanently loses any memory changes that the sandbox hasn't saved yet. With your client pointed at your own server, use this sequence to give the sandbox time:

1. Wait until the session is no longer `running`; otherwise the server can refuse to archive it.
2. Copy the `/workspace` files you need, since archiving removes the volume.
3. Archive the session.
4. Wait 2 minutes.
5. Delete the session.